An architecture firm wants its structural engineer, who works for a different company, to look at one plan summary made as a Claude artifact. The project manager would like to name that one person instead of passing around an open link. Email invitations outside your organization is the setting for this on Claude Team and Enterprise plans. It lets users invite specific outside people to an artifact by email.

The firm's Owner turns it on in Organization settings > Artifacts. The engineer then signs in to Claude with the address that was invited. The firm already has External sharing on, which lets anyone with a link open an artifact, but that doesn't enable invitations. The two settings are separate, and turning on either one leaves the other as it was.